**Searching for artists, festivals and tracks in Claude**

Searching music industry data from within Claude is split across three tools in one marketplace plugin, with a separate tool named for each subject. Artists have `search_artists`, festivals have `search_festivals`, and tracks have `search_tracks`. No other tool on the plugin's list of 23 has a name starting with `search_`. All three belong to Viberate music data, listed in the Claude marketplace on claude.com.